A product manager who reads code slowly has been asked to judge whether an agent's reasoning in a demo made sense. He worries that the demo's input files will run to thousands of lines, leaving him to take the output on trust.

The Claude Managed Agents tutorials in Anthropic's claude-cookbooks repository avoid that problem on purpose. Their fixtures, the sample inputs that the notebooks read from `managed_agents/example_data/`, are deliberately small. Each is sized for a person to read in a couple of minutes, so he can open the files himself and follow what the agent is reasoning about.

The size also has a lower limit: each fixture is kept large enough that something genuine remains to figure out. The `gate/` directory, for example, holds one `policy.yaml` file and twelve receipts, which he can read before he watches the agent work through them.